# How to attach a customer-managed key to a workspace in the Claude Console

These steps connect a customer-managed key (CMEK), an encryption key kept in your own key management service, to a Claude Platform workspace. You must be an Organization Admin, and your organization must already have access to customer-managed keys. Customer-managed keys are offered through Enterprise Frontier Safeguards (EFS, in beta), among other routes.

**1. Create and register the key.** Make the key in your key management service, then register it with Anthropic by following the guide for that service.

**2. Prepare storage, if it's yours.** When the workspace is going to use customer-owned storage, meaning a bucket of your own, connect a storage destination to the organization under **Storage destinations** first. A workspace that uses EFS follows the EFS setup steps for Claude Platform.

**3. Pick the right moment.** Do the attachment before the workspace starts serving traffic. On a workspace that's already handling requests, the key can need up to a day before it takes effect.

**4. Open the Data retention page.** In the Claude Console, go to https://platform.claude.com/data-controls/retention and choose the workspace at the top of the page.

**5. Select and save.** Under **Encryption key**, choose your key and save. This action is permanent, so confirm both the workspace and the key beforehand.

**6. Repeat.** Keys are attached workspace by workspace, so go through steps 4 and 5 again for every other workspace that should use the key.

For a workspace on Anthropic-managed storage, saving the key is the last thing to do. Claude Platform on AWS and Claude Models on Google Cloud (Anthropic managed) have setup steps of their own.